Success from the revocation endpoint in Sign in with Claude (beta), `https://auth.claude.com/v1/oauth/revoke`, doesn't by itself prove that a user was unlinked. A response such as `{"revoked_connection_ids": ["ocon_01HV9Z"]}` confirms which sign-in connection ended, while a response with no IDs means none did. That can happen if the link was already gone or if the token falls outside the sign-in revocation rules. The fallbacks for a link that may be live are an unlink in the Claude Console or one by the user on claude.ai. The field to inspect is `revoked_connection_ids`.